**Verifier output format in the math-olympiad skill**

A verifier agent in the math-olympiad skill (anthropics/claude-plugins-official) returns one of three verdicts on a proof: HOLDS, HOLE FOUND or UNCLEAR. A HOLE FOUND verdict carries four further fields: a quotation of the problematic step, the check pattern that fired, the specific reason the step breaks, and whether it can be fixed.

```
**Verdict**: HOLDS | HOLE FOUND | UNCLEAR

**If HOLE FOUND**:
- Location: [quote the problematic step]
- Pattern: [which check fired, or "other"]
- Why it breaks: [specific]
- Fixable?: [yes with X / no, fundamental]
```